On Claude Platform, the default workspace exists in every organization, and three operations are unavailable for it: renaming, archiving and deleting. The Update Workspace endpoint accepts its `wrkspc_` ID but rejects a new name. Unlike the additional workspaces that an organization creates to separate projects, environments or teams, the default workspace has no member list of its own, because access to it follows each member's organization role.